**Glossary: five names you meet when sending Claude a plain JSON schema**

**Raw schema.** This is a JSON schema sent to the Claude API as ordinary JSON so that structured outputs, the feature that makes Claude's reply follow a schema, can apply it. The raw form fits schemas read from a file, lifted from an OpenAPI spec or built by code while the program runs. It is intended for cases where no type in your programming language defines the schema.

**`output_config.format`.** The Messages API field that holds the schema. `output_config` is a top-level member of the request body, a sibling of `model`, `max_tokens` and `messages`. Its `format` value has two keys:

```json
{"type": "json_schema", "schema": {"type": "object", "properties": {"name": {"type": "string"}}, "required": ["name"], "additionalProperties": false}}
```

**`transform_schema()`.** A function in the Python `anthropic` package. Its input is a raw JSON schema or a Pydantic model, and it moves constraints that the API doesn't support into field descriptions. You call it ahead of the request.

**`jsonSchemaOutputFormat()`.** A TypeScript SDK helper exported by `@anthropic-ai/sdk/helpers/json-schema`. It wraps a plain schema, and the wrapped value becomes `output_config.format` in a `client.messages.parse()` call. The parsed object appears on `response.parsed_output`. Zod is not needed, and the helper does not validate the response.

**Strict tool use.** The behavior turned on by `strict: true` on a tool. It runs through the same grammar pipeline as structured outputs, and so it has the same qualified zero data retention status. Prompts and Claude's outputs are not stored, the schema alone is cached for up to 24 hours since its last use, and Covered Models are subject to restrictions.